**Support reply: "Users see only the ending of long code execution answers" (Claude Messages API, Python SDK)**

Thanks for sending your helper. Nothing is failing; you are displaying one piece of a turn that spanned several requests.

Server tools such as code execution and web search run inside a server-side sampling loop, which allows 10 iterations by default. When the loop reaches that limit, the response has `stop_reason` `pause_turn`. Your helper does the right thing by appending the paused content to `messages` unchanged and sending the request again with the same `tools`. However, it returns only the last response, and that response carries just the final part of the turn. Collect the paused responses as well, and you can show everything or continue the conversation later:

```python
def handle_server_tool_conversation(client, user_query, tools, max_requests=5):
    messages = [{"role": "user", "content": user_query}]
    container_id = None
    responses = []

    for _ in range(max_requests):
        response = client.messages.create(
            model="claude-opus-5-6",
            max_tokens=4096,
            messages=messages,
            tools=tools,
            container=container_id,
        )
        responses.append(response)
        if response.stop_reason != "pause_turn":
            break
        messages.append({"role": "assistant", "content": response.content})
        if response.container:
            container_id = response.container.id

    return responses
```

Call it with `[{"type": "code_execution_20250825", "name": "code_execution"}]` as `tools`.

Two details deserve a look before you deploy. First, keep the `container_id` lines. When a response includes a `container`, the next request has to send its ID back; otherwise that request starts a new container, and any files written earlier in the turn are gone. Second, check `responses[-1].stop_reason`. If all five requests paused, the loop ends because of the cap, and the turn is still unfinished.

This code assumes that your requests don't enable Resumable Messages, a beta feature in which a paused turn is continued with a resumption token.